**`ClaudeCode.ManagedSettings.Configuration` (Anthropic Go SDK, beta)**

`client.Beta.Organization.ClaudeCode.ManagedSettings.Configuration` has two beta methods in the Anthropic Go SDK. `Get` reads the organization's Claude Code managed settings configuration with a GET request, and `Update` changes it with a POST request. The path for both is /v1/organizations/claude_code/managed_settings/configuration. Neither method takes an ID argument, and each returns `*anthropic.BetaClaudeCodeManagedSettingsConfiguration`.

```go
client.Beta.Organization.ClaudeCode.ManagedSettings.Configuration.Get(ctx context.Context, query anthropic.BetaOrganizationClaudeCodeManagedSettingConfigurationGetParams) (*anthropic.BetaClaudeCodeManagedSettingsConfiguration, error)
client.Beta.Organization.ClaudeCode.ManagedSettings.Configuration.Update(ctx context.Context, params anthropic.BetaOrganizationClaudeCodeManagedSettingConfigurationUpdateParams) (*anthropic.BetaClaudeCodeManagedSettingsConfiguration, error)
```